The `status` of a Claude Managed Agents (beta) session is an aggregate of its threads' statuses. Threads are the separate event streams in which the coordinator and each subagent of a multiagent session run, and each has a `status` of `running`, `idle`, `rescheduling` or `terminated`. If any thread is `running`, then `session.status` is `running`. The session-level value doesn't identify which thread is working; listing them with `GET /v1/sessions/{sid}/threads` shows each thread's own status.